**`resource_metadata` and `scope` in MCP challenges**

`resource_metadata` and `scope` belong in the `401` and `403` challenges of a protected Model Context Protocol (MCP) server, wherever the SDK allows you to include them. List every scope the operation needs at once. Leave `offline_access` out of the challenges and out of `scopes_supported` in the server's Protected Resource Metadata, because the MCP server doesn't need refresh tokens.